**The empty-or-null check for plugin settings**

`[[ -z "$VALUE" ]] || [[ "$VALUE" == "null" ]]` is the test that plugin-dev's plugin-settings parsing guide applies to missing or empty fields in a Claude Code plugin's `.claude/plugin-name.local.md` file. The guide lists `field1:`, `field2: ""` and `field3: null` as forms such fields can take. When the test succeeds, the script substitutes a default. Here `$FRONTMATTER` holds the extracted YAML block:

```bash
VALUE=$(echo "$FRONTMATTER" | grep '^field1:' | sed 's/field1: *//')

if [[ -z "$VALUE" ]] || [[ "$VALUE" == "null" ]]; then
  VALUE="default"
fi
```